**Q: To give context for my use case at an MCP Financial Services Interest Group call, I was going to walk through our costs and which client segments we target. Fine?**

Leave that material out. Competitively sensitive or non-public business information is out of scope for the Financial Services Interest Group (FSIG), under the Antitrust Policy of the Model Context Protocol (MCP) community. The excluded subjects are pricing, costs, margins, customer lists, market segmentation and competitive strategy. Your costs and your client segments both appear on that list. Present the use case in terms of the MCP adoption or interoperability problem you ran into, without the business figures or the strategy behind them.